**Linking group members to activity, chats and sessions**

Connecting a group's members to their sessions depends on the kind of session. For local sessions and remote sessions owned by a user, compare against `user.id`. For remote sessions owned by an agent, check `started_by_user.id`, which holds a human's ID only if one was recorded. The Activity Feed, chat list and remote session list all accept the same `user_...` value. In the Claude Compliance API, that value is the `user_id` field returned by List Compliance Group Members.